**My `Monitor` allow rule used to work fine in Claude Code auto mode. After updating, it seems ignored. What changed?**

You're remembering the behavior before v2.1.236. Those versions left `Monitor` allow rules in effect in auto mode, so a rule that matched the whole tool approved Monitor commands without review by the classifier, the model that checks actions in your place.

Claude Code now drops `Monitor` allow rules when you enter auto mode. The reason is that it runs Monitor commands through the shell, which puts such a rule among the broad allow rules that grant arbitrary code execution, like `Bash(*)`. Your rule isn't lost: Claude Code restores it when you leave auto mode.